On the Claude API, `schema_enforcement_failed` is the stop reason for a turn whose output never matched the schema. A manual tool loop treats it as a failure and executes no tools for that turn. In Python the check comes before the loop collects any `tool_use` blocks.

```python
if response.stop_reason == "schema_enforcement_failed":
    raise RuntimeError("output never matched the schema")

tool_uses = [b for b in response.content if b.type == "tool_use"]
```